A new contributor to the Anthropic Ruby SDK has only ever watched text arrive in a stream, piece after piece, and she writes her handling of another content type on that model: start empty, then append each fragment. CLAUDE.md in `anthropics/anthropic-sdk-ruby` lists this among the streaming assumptions that don't hold and notes that each of them has bitten the accumulator, the code that builds the final message from events, at least once.

Not every content block streams as text-style appends. Some blocks arrive complete at `content_block_start`, the event that opens a block. Others arrive as a placeholder plus one delta, and compaction is the example CLAUDE.md gives. Her code has to allow for these shapes too, because the accumulated message must equal the non-streaming `Message` in both GA and beta.